**The refusal text goes to Claude**

Whatever wording you attach to a blocked address is what Claude reads in place of a loaded page, and your driver's `navigate` method is never entered. In the TypeScript SDK's beta browser toolset, you produce that outcome by throwing `ToolError` from the URL policy; Python code raises it. A policy that simply returns, with no value, permits the navigation. Here `isAllowed` is a boolean test you write:

```typescript
import { type BetaURLContext, ToolError } from "@anthropic-ai/sdk/helpers/beta/toolsets";

function urlPolicy(ctx: BetaURLContext, url: string): void {
  if (!isAllowed(url)) {
    throw new ToolError(`blocked: ${url} is not on an allowed host`);
  }
}
```